Before asking two hundred developers to change their setup, an IT administrator wants to know what Claude Code will stop sending to the company's LLM gateway once pre-release capabilities are switched off.

With `CLAUDE_CODE_DISABLE_EXPERIMENTAL_BETAS=1`, Claude Code drops these, among others, along with their paired `anthropic-beta` values:

* Context management and its `context_management` body field
* Beta tool schema fields such as `strict` and `defer_loading`
* The structured-output field `output_config.format`, on Claude Code v2.1.287 or later
* The `output_config.task_budget` field
* MCP tool search

The standard tool fields `name`, `description`, `input_schema` and `cache_control` stay. Without tool search, every MCP tool loads upfront. The exception is a session where the organization's managed settings keep tool search on, which needs Claude Code v2.1.227 or later and applies only to some connection types.